`vaults.create`, `vaults.get`, `vaults.list`, `vaults.update`, `vaults.archive`, `vaults.delete` and `vaults.verify` are the seven Google Cloud IAM permissions for vaults, the resources that hold credentials, on Claude Models on Google Cloud (Anthropic managed). Four of the seven also reach the credential routes under `/v1/vaults/{vault_id}/credentials`. Reading a credential uses `vaults.get`, creating, changing or deleting one uses `vaults.update`, archiving one uses `vaults.archive`, and checking a stored MCP OAuth credential uses `vaults.verify`.